Someone who hands work to Claude throughout the day is the power user Anthropic has in mind for the $200 per month Ultra plan, which includes even more Claude Cowork, Claude's way of completing multi-step tasks across files and tools. Everyday use on longer, more complex tasks is the case Anthropic makes for the $100 per month Max plan, which also comes with Cowork. Neither figure includes applicable tax. Both plans carry usage limits, and Anthropic may change its prices and plans at its own discretion.